**I pressed Ctrl+C in an attached background session to kill my `/loop`, but it kept going. Is that a bug?**

That is intended behavior as of Claude Code 2.1.295 (October 8, 2026). At the idle prompt of an attached background session, Ctrl+C was changed to leave a pending `/loop` wakeup alone. Pressing Ctrl+C twice detaches you from the session while the loop carries on running. The key that stops the loop is Esc. So choose by what you want: two presses of Ctrl+C to step away and let the loop continue, or Esc to end it.